The Free plan limits an existing Claude profile after a downgrade. Artifacts you added don't show on the profile, their public links may stop working, and you can't add or update any. You can remove your name, bio, links, or collections, and you can make the profile private, but you can't add or change those details. Making the profile public again requires a Pro, Max, or Ultra plan. You keep your username. Claude profiles are in beta on Ultra plans.